# Lab Exercise: Get a Local PDF to Claude from the Shell

**Goal.** Practice two ways of handing a PDF to the Claude API with Anthropic's `ant` CLI. Place any scanned document in your working directory as `scan.pdf`.

**Task 1: inline it in a message.** A document block carries the PDF as base64 in `source.data`. Inside the structured `--message` value, the quoted string `"@./scan.pdf"` is replaced by the file.

```sh
ant messages create --model claude-opus-5-6 --max-tokens 1024 \
  --message '{role: user, content: [
    {type: document, source: {type: base64, media_type: application/pdf, data: "@./scan.pdf"}},
    {type: text, text: "Extract the text from this scanned document."}
  ]}' \
  --transform 'content.#(type=="text").text' -r
```

**Task 2: upload it.**

```sh
ant files upload --file ./scan.pdf
```

**Check your understanding.**

1. *Where did the base64 encoding in Task 1 happen?* In `ant`. It encodes binary files referenced with `@` automatically. Should you need to dictate the encoding, start the reference with `@data://` for base64 or `@file://` for text.
2. *Why does Task 2 have no `@`?* The `--file` flag on `files upload` is defined as a file path, and such flags accept the bare path.
3. *Why filter on `type=="text"` rather than take the first block?* In the `claude-opus-5-6` response, the first entry of `content` can be a thinking block. The `--transform` value is a GJSON path that finds the text block by its type, wherever it sits.
4. *What does `-r` add?* It is short for `--raw-output` and prints the string without quotes, ready for other shell tools.